**Q: I'm giving Claude a narration script for a QuickDesign video. Does it rewrite my text for the prompt or pass it through?**

It passes it through. The QuickDesign skill, part of the quickdesign plugin in the anthropics/claude-plugins-community GitHub repository, covers this in its reference file `script-and-duration.md`. When you supply a script (TTS-style narration text) and `--generate-audio` is on, Claude is told to put the script verbatim into the video prompt as quoted speech. The camera, lighting and framing description stays around that quote, so the spoken line sits inside the scene description. The exception is a pure action prompt with no spoken content. Stripping the text is fine in that case, but the skill tells Claude to check first.